The `schedule` block in a Claude Managed Agents deployment file makes the deployment run on a recurring basis. It takes `type: cron`, an `expression` and a `timezone`. In the Field monitor quickstart, the expression `"0 9 * * 1"` with `America/Los_Angeles` means Mondays at 9:00 in that time zone.

```yaml
schedule:
  type: cron
  expression: "0 9 * * 1"
  timezone: America/Los_Angeles
```